In a C# desktop app for drafting wedding speeches, the backup model has its own custom settings. They take effect in the developer's non-streaming tests, then vanish in the real app, where text streams into the window.

The app uses client-side fallback, the beta Claude SDK middleware that retries a refused request on a list of fallback entries, each describing a model to try. In a stream, the C# SDK applies only `model` and `speed` from an entry and ignores anything else on it. The TypeScript, Java and Ruby SDKs behave the same way.

The developer can pick between two fixes. Setting the value on the request itself works because a retry sends the original request's settings, though the first model then receives the value too. Turning off streaming for that request avoids the restriction, which applies only in a stream.